A newly hired operations coordinator at a brokerage is asked to find an example of a trading firm that put an AI assistant in the hands of staff across the whole company, not only in one department. She needs a named company and the product it chose.

IG Group fits the request. Anthropic's Claude Enterprise case study describes IG Group as a global leader in online trading and financial services, and reports that it uses Claude for Work to streamline internal processes across teams and departments. The emphasis is on employees: IG Group gave its staff Claude's capabilities, and the case study says this enhanced productivity, accelerated time-to-market and delivered significant cost savings. The departments it covers include HR, marketing, analytics and development, so the coordinator can point to uses in both technical and non-technical teams.